**The `summarize_issues` span pattern for session events (Anthropic Ruby SDK)**

`summarize_issues` is an example name for an application's own OpenTelemetry span, opened with `tracer.in_span` on the application's tracer. The body of the block is where the session event gets sent, using the Anthropic Ruby SDK method `client.beta.sessions.events.send_` from the SDK's `beta` namespace. With the call placed there, the application's span contains the SDK span, and the SDK span contains the Claude API span.

```ruby
tracer.in_span("summarize_issues") do
  # ... send the session event with client.beta.sessions.events.send_ ...
end
```